In a Redis key per chat, the developer of a debate-practice app stores which model rescued a declined turn, then overrides the model name on later turns. It works, but it is bookkeeping she would rather drop.

Client-side fallback, the beta SDK middleware that retries refused requests on listed models, has a state object for this purpose. She creates one per conversation and passes it with every request. It records the model that took over, so later turns skip the model that declined. In Python the object is `BetaFallbackState()`, applied with `with state:` around each call:

```python
from anthropic import Anthropic, BetaFallbackState, BetaRefusalFallbackMiddleware

client = Anthropic(
    middleware=[BetaRefusalFallbackMiddleware([{"model": "claude-opus-4-8"}])],
)
state = BetaFallbackState()

with state:
    response = client.beta.messages.create(
        model="claude-opus-5-5",
        max_tokens=1024,
        messages=[{"role": "user", "content": "Rebut my opening argument."}],
    )
print("Served by", response.model)
```

A new debate gets a new state object.